A student building his first Zoom app has picked the calls he wants for reading agent schedules. Now he must decide which permissions the app should request, and he is tempted to guess one broad permission that covers all of them.

The Workforce Management reference in the Zoom plugin, found in Anthropic's knowledge-work-plugins repository, advises checking first. It notes that scope names, the named permissions an API call requires, are defined per operation in the Zoom Workforce Management API and are frequently granular. Its endpoint tables list methods, paths, summaries and operation IDs, with no scopes.

Its instruction reads: "Check the API Hub operation page for the exact scopes before implementation." The student therefore opens the Zoom API Hub page for each operation he plans to call, such as `listSchedules`, and notes the exact scopes before writing code.